"Can we hand our browser driver to Managed Agents and delete our own loop?" asks an engineer on a newsroom's fact-checking tool. The tool has Claude open cited webpages and compare quotations, and the hand-written TypeScript loop that relays each click has become a chore to maintain.

Managed Agents is not an option here. The browser and computer use SDK toolsets, the Python and TypeScript classes that connect Claude to a browser or desktop you supply, are not available for Managed Agents. They are supported through the Messages API, in beta, on select models.

The hand-written loop can still go. The SDK's tool runner runs the agentic loop over the Messages API: call `client.beta.messages.toolRunner` in TypeScript and put the browser toolset instance in `tools`. The SDK sends each call that passes the configured checks to the driver and builds the `tool_result`.